**Work that a whole Slack channel can follow and redirect**

When a team wants to watch a task progress and let any member change its direction, the request belongs in a Slack channel. A teammate who didn't start the thread can still read Claude's checklist, see the results and post a reply that steers what happens next. Two people asking in the same channel get identical access, because an admin decides what Claude can reach there. This is how Claude Tag, Claude working in Slack, behaves in channels.